A chief legal officer at a retail chain is asked by her finance director what an AI system would actually do for her five lawyers, and what would stay with them. Anthropic's positioning of Claude for legal teams gives her a dividing line. Claude handles the first pass in three areas: contracts, regulatory change, and renewals. The stated purpose is that the team "can spend its time on the decisions that need a lawyer." She can tell the finance director that Claude would do the initial work on incoming contracts, changing regulations, and renewals, while her lawyers keep the decisions. Anthropic says its ready-to-use legal artifacts, which are editable templates, are built for this range of work, from scanning regulatory change to reviewing contracts to tracking renewals.